A team's AI practice can move ahead of its written AI policy, and the evidence sits in its saved work: impact assessments, triage results and vendor AI reviews. Anthropic's ai-governance-legal plugin sweeps the folder holding those files to spot the drift. Teams that keep no such folder yet get nothing from the sweep until they begin saving outputs, though they can still use direct-query mode and ask, "we want to start doing X, does our AI policy cover it?" The skill offering both modes is /policy-monitor, in the claude-for-legal repository.